A contractor named Tomás is about to start mass translation of a client's logistics codebase and wants a checklist so that he doesn't launch half-prepared.

The Claude Code Migration Kit lists four prerequisites for its Step 3 prompt, `prompts/04-translation-kickoff.md`:

1. An amended `RULEBOOK.md`, holding the translation rules that every agent reads.
2. A complete inventory.
3. A manifest at `migration/manifest.tsv` that maps each source path to a target path, following the rulebook's naming rules.
4. The kit's `templates/settings.json` copied to the target repo's `.claude/settings.json`.

The fourth item is there so that the banned commands are actually denied. Tomás has to make that copy himself, since the prompt forbids Claude from installing the file. The manifest also has a working role: the translation queue consists of its entries that have no translated file on disk yet.